**Q: Someone on our team claims the Apple Foundation Models hookup only covers a couple of Claude models, and that those are past beta. Accurate?**

Both halves are off. On the Claude API, Apple Foundation Models support is provided through the Messages API and is listed for all models. Its status is beta everywhere, with no model exempt, so `claude-opus-5-6` and `claude-haiku-4-5-20251001` carry the same beta label here. You reach it with the Claude for Foundation Models Swift package, which targets the server-side language model API that Apple introduced in the OS 27 betas. It needs iOS 27, macOS 27, visionOS 27 or watchOS 27 plus Xcode 27, all in beta, and APIs might change during that time.